Two lines of the agent configuration in the Docker self-hosted sandbox demo of anthropics/claude-quickstarts can be deleted safely, and both sit under `metadata` in the frontmatter of `agents/sandbox-demo.md`. Letting Anthropic know which quickstart the agent originated from is the job of this key:

```yaml
anthropic_cookbook: claude-quickstarts/self-hosted-sandboxes
```

Identifying the particular example inside that quickstart is the job of the other key:

```yaml
anthropic_quickstart: self-hosted-sandboxes/docker
```